**Which summarizing workloads move to AWS with their model unchanged**

A workload that requests summaries with the `compaction` parameter on the Claude API finds its model listed on Claude Platform on AWS if it runs Claude Haiku 5.5; Claude Sonnet 4.6, 5, 5.5 or 5.6; Claude Opus 4.6, 4.7, 4.8, 5, 5.5 or 5.6; or Claude Fable 5, 5.1 or 5.2. A workload on a Claude Mythos model doesn't, since no Mythos model appears there. Those fourteen models make up the beta (`compact-2026-09-04`, Messages API) of on-demand compaction on Claude Platform on AWS.